**Reviewer scorecard for legal summaries generated by Claude**

Use this card when you are handed a legal document together with the summary that Claude wrote for it. Summary quality is notoriously hard to evaluate. Many natural language processing tasks have clear-cut, objective metrics, but summarization often does not, and two readers may value different aspects of the same summary. Expect subjectivity, and rate each row separately.

| Criterion | Question to ask |
| --- | --- |
| Factual correctness | Does the summary accurately represent the document's facts, legal concepts and key points? |
| Legal precision | Are the terms and the references to statutes, case law or regulations correct and in line with legal standards? |
| Conciseness | Has the document been condensed to its essentials with no important detail lost? |
| Consistency | Across several documents, did Claude keep the same structure and approach? |
| Readability | Is the text clear and easy to understand for its intended readers? |
| Bias and fairness | Are the legal arguments and positions depicted fairly and without bias? |

Notes for scoring:

- The first two rows are distinct checks. One compares the summary with what the document says, and the other tests the legal terminology and references.
- Consistency applies when multiple documents are summarized, so read several summaries side by side.
- A short summary still fails conciseness if it dropped something important.
- Find out who the audience is before rating readability. For readers who are not legal experts, the summary should not contain legal jargon that could confuse them.